A ticketing company keeps staging and production in separate identity domains. Its support-reply drafter already calls the Claude API from production, and the developer hopes to reuse the same registration for staging.

These domains are trust domains in Idira Secure Workload Access (SWA), and the registration is a federation issuer in Workload Identity Federation, which exchanges SWA's tokens for Anthropic access tokens. Each trust domain has its own issuer URL and its own signing keys, so one federation issuer must be registered for each trust domain.

For staging, request that trust domain from the Secrets Manager API and find `jwt.discovery_endpoints.oidc_discovery_url` in the response. Remove `/.well-known/openid-configuration` from the end to get the issuer URL, and register a second federation issuer with it in the Claude Console.